Tom and his partner are ready to plan a remodel with Claude, but they are unsure what to hand over first. Tom starts typing a long description of the rooms they like and keeps getting stuck on adjectives.

For a renovation plan built from design inspiration, the required context for Claude is images. Tom can upload Pinterest boards, screenshots of interior design that the couple loves, or photos of specific elements that caught their eye. Claude analyzes these reference images to identify the style and to find pieces that match it and are worth the investment.

Web search is optional context. Claude can search the web to find retailers that match the design style at different price points.